**Claude for Teachers: premium features, curricula and Skills**

Claude for Teachers is an offering from Anthropic that gives US K-12 educators and districts free access to premium Claude features. The two features that Anthropic names first are teaching skills and a connection to evidence-based curricula aligned to state standards.

An individual educator reaches these features through the plan for verified US K-12 teachers, which costs nothing. It consists of a free account with premium Claude features, Skills for teaching workflows, and connectors to evidence-based curriculum, among them Learning Commons. The plan also states that models are never trained on the teacher's conversations.

Learning Commons supplies the link to standards. When an educator connects to it, Claude gains access to academic standards across all 50 states, and lesson plans are grounded in evidence-based curricula. Anthropic describes the purpose of such trusted curriculum sources as letting teachers build lesson plans grounded in their own state's standards.

Skills address how the work is done. In this product a Skill captures something that a teacher wants Claude to follow repeatedly. Two kinds come already built in: lesson planning and differentiation. Teachers can go further and customize Skills of their own, and Anthropic gives a rubric and a teacher's report-card format as examples. Anthropic says that once such a Skill exists, Claude follows it every time.

The two features therefore cover different needs. The Learning Commons connector brings in outside standards and curricula, while a custom Skill brings in the teacher's own format.